**New admin here. Is a Cowork plugin just on or off for the organization, or is there something in between?**

There's more range than that. For Cowork on Claude Team and Enterprise plans where members see Chat and Cowork as separate options, owners have four ways to handle plugins:

- **Require** them.
- **Install them by default.**
- **Make them available.**
- **Hide** them.

Requiring a plugin and installing it by default are listed as two distinct choices, as are making it available and hiding it, so pick the one that matches how you want members to meet that plugin. The guide "Manage plugins for your organization" covers how to set each of the four.